An event-planning app generates seating charts with self-hosted Claude Managed Agents on Docker Compose. After going back to a 0.16.x release, a developer sees that last week's charts have vanished from a session's working folder. A chart written this morning was also gone once the sandbox stopped.

Both symptoms have one cause. Releases 0.16.x and earlier don't mount session volumes, the on-disk storage that holds a session's files. Earlier files are therefore missing from `/workspace`, and new files last only until the sandbox stops.

Last week's charts can be recovered, because the volumes are still on disk and you can copy the files from them. This recovery works only on Docker Compose. While the app stays on 0.16.x or earlier, the developer can't count on `/workspace` to hold new output beyond the life of the sandbox.